A practitioner who serves multiple clients may need to create a matter, change which matter is active, see a list of matters or archive one. The Commercial Legal plugin in the Claude marketplace covers these needs with five actions on matter workspaces: new, list, switch, close and detach (practice-level). They are offered by the component called matter-workspace.